**In Python message thread code I keep seeing `replayed = previous_id is not None`. What does that line track, and what resets it?**

It runs after a successful create request in hand-written code for Claude Messages API message threads (beta `message-threads-2026-08-12`). If `previous_id`, the stored id of the last response, was already set, this create replaced an existing thread by resending the whole conversation, so `replayed` becomes true. On a first turn it stays false. A successful continue request sets `replayed = False` again. The flag matters when a continue request fails with `thread_not_found` while it is set, which points to a conversation the API can't store. The code then gives up on threading for that conversation instead of replaying it in full on every turn:

```python
if code == "thread_not_found" and replayed:
    threaded = False
```